Whether a dream produces a fresh memory store or modifies the store it was given as input became a choice for Go developers on 2026-08-10. The setting that controls it, passed when the dream is created, is `output_behavior`, and it arrived in `anthropic-sdk-go` 1.63.0. That was one month after release 1.57.0 (2026-07-10) first brought dreaming support to the Anthropic Go SDK.